**Q: Content my helper can't convert, in anthropic-sdk-typescript: stringify it or throw? And how should I log or warn?**

Throw. The CLAUDE.md guide in anthropics/anthropic-sdk-typescript, the Anthropic SDK for TypeScript, tells contributors to throw a typed error for content the SDK can't convert, so that the caller can catch it. Its example is `UnsupportedMCPValueError`. It says plainly not to turn such content into text quietly.

For messages, the guide gives two more conventions. Code running in middleware logs through `ctx.logger`, and a deprecation message starts with the prefix `Anthropic:`.